The first-run exception in the Compliance API's daily Security posture check removes the 15-day wait for decision-table rows 10 and 11. Your first run for an organization is marked by the `evaluated_at` of its first 200 from the endpoint. If that run finds an attestation with no matching stored activity (row 10), or `status` `failed` with a `null` `current_value` and no stored `control_failed` attestation (row 11), store the placeholder, a stand-in record, immediately. It does not go to anyone for review.